**When a connector and an export cover the same data**

A plant may have both a live ERP connection and an exported copy, and their keys may barely match or not match at all. Someone then has to say which one is authoritative, and the decision is stored entity by entity in the ERP scope so it need not be asked again. An example entry looks like this:

```markdown
- **Source of truth:** items, sales orders - NetSuite connector; work orders -
  MES export
```

In Claude for Manufacturing, the `data-consolidate` skill raises the question after comparing key overlap ahead of the join.